**Am I right that WooCommerce Customer Support by Chatway reads my store's live orders directly? It answers order questions, so I figured it must.**

No, that belief is mistaken. The plugin's listing in the Claude marketplace says it "Works with Chatway conversations without direct access to live orders." It can draft personalized replies to order, shipping and refund questions, according to that listing, but the material it works with is the conversations in Chatway. If a customer asks about the current state of an order, the plugin has no direct view of the live order in WooCommerce. Its reply skill, chatway-ai-reply-assistant, draws on conversation history and your Chatway knowledge base.